Monday's planning meeting at a car-auction startup produced two tickets. One says the condition-report writer keeps paying for the same long grading guide. The other says dealers want to know what a bulk upload will cost before it runs. The developer wonders whether one fix closes both.

They need different tools, and the Claude API TypeScript SDK has one for each. Prompt caching, set with `cache_control` on `client.messages.create`, lowers the price of repeated context after a full-cost first request. Token counting, through `client.messages.countTokens`, estimates input cost before a request is made.

```typescript
// Ticket 1: cheaper repeated context
const response = await client.messages.create({
  model: "claude-opus-5-6",
  max_tokens: 16000,
  cache_control: { type: "ephemeral" },
  system: system,
  messages: messages,
});

// Ticket 2: estimate before sending
const countResponse = await client.messages.countTokens({
  model: "claude-opus-5-6",
  messages: messages,
  system: system,
});
const estimatedInputCost = countResponse.input_tokens * 0.000004;
```

The multiplier reflects the `claude-opus-5-6` input price of $4 per 1M tokens.